**OpenTelemetry export in Claude Desktop on 3P**

The OpenTelemetry export is a feature of Claude Desktop on third-party (3P), the form of the app that an organization configures with an inference provider such as Google Cloud's Agent Platform, Amazon Bedrock, or Microsoft Foundry. It sends session activity to an OpenTelemetry collector that the organization owns. This connection stays off until someone sets it up. It is independent of the operational telemetry, meaning crash reports and product analytics, that the app sends to Anthropic by default.